**I assumed the Viewer role on Claude Models on Google Cloud (Anthropic managed) shows only session metadata. It can't see what happened inside a session, right?**

It can. `roles/claude.viewer` includes the Google Cloud IAM permission `sessions.get`, which reaches well beyond the session object. That single permission authorizes reading:

- the session, at `GET /v1/sessions/{session_id}`
- its event history, at `GET /v1/sessions/{session_id}/events`
- its event stream, at `GET /v1/sessions/{session_id}/events/stream`
- its resources, under `GET /v1/sessions/{session_id}/resources`
- its threads, under `GET /v1/sessions/{session_id}/threads`, including each thread's `/events` and `/stream` routes

Anyone you grant the Viewer role can consequently read the full event history of every session. `roles/claude.user` and `roles/claude.admin` hold `sessions.get` as well.